A consultant juggles several clients' AWS accounts and selects one with `--profile` on every command. He added `aws *` to Claude Code's list of commands that skip the sandbox, and is puzzled that those commands still report missing credentials.

That list is `sandbox.excludedCommands`, part of Bash sandboxing, which restricts Claude's shell commands and hides saved AWS credentials by default. An `aws` command with `--profile` or an `AWS_PROFILE=` prefix stays sandboxed under an `aws *` pattern, so the exclusion doesn't help him.

Such commands need `allowRead` and `allowWrite` entries instead. He adds the AWS location to `filesystem.allowRead` in his user settings, letting any sandboxed command read it. For profiles that assume a role or use SSO, he creates `~/.aws/cli/cache` and adds it to `filesystem.allowWrite`, plus `~/.aws/sso/cache` for SSO. Any sandboxed command can then replace the cached credentials or plant a symlink that makes `aws` write outside the sandbox.